Added complexity in a Claude prompt can affect how well the model performs, so a safeguard that brings complexity carries a cost. That cost has to be set against how likely the prompt's sensitive information is to leak. As of July 2024, this trade-off between leak risk and model performance was the basis for deciding whether to protect a Claude prompt against prompt leaks.